**The latest `session.status_idle` event as a reconnect checklist**

The most recent `session.status_idle` event tells a reconnecting client what a paused Claude Managed Agents (beta) session needs: its `stop_reason.event_ids` lists the tool calls to answer. One caveat applies to async tools, which let the agent continue while a call waits. In sessions that have them the list can be incomplete, so also answer calls in the event history that still await your response.